Finding field positions on an image-based PDF form starts with turning the pages into images by running `python scripts/convert_pdf_to_images.py <input.pdf> <images_dir/>`. Each page image is then examined for labels, entry areas and checkboxes, whose pixel positions need only be approximate at that stage. Zooming sharpens the estimates, the refined image coordinates are written into `fields.json`, and the bounding boxes are validated last. This five-step sequence is Approach B, Visual Estimation, in FORMS.md of the pdf skill in anthropics/skills.